A museum runs two Claude-powered products: an audio-guide script writer that calls the Messages API, and an exhibit-research helper on Managed Agents. The developer wants one shared settings file that decides how Claude reasons before answering, and can't find where the setting goes in the helper.

The feature is thinking, in which Claude works through a problem before it answers, and its controls differ by product. In the Messages API, the caller sets the `thinking` parameter on the request:

```python
response = client.messages.create(
    model="claude-opus-5-6",
    max_tokens=16000,
    thinking={"type": "adaptive"},
    messages=[{"role": "user", "content": prompt}],
)
```

That Python call covers the script writer. Managed Agents works another way: thinking is always on, Managed Agents sets the thinking configuration itself, and the agent definition has no `thinking` field. The shared file can therefore carry a `thinking` value for the Messages API product only.